Every morning a ski resort publishes a snow report written by an agent on Claude Managed Agents (beta). The developer's plan for trying a new Claude model is to switch the live agent overnight, read the result, and switch back if it looks wrong.

A copy of the agent answers the question without touching the original. Set the copy up the way the upgraded agent would be:

- the new model
- the draft prompts written for that model
- the chosen model settings (`effort`, `speed`, `inference_geo`)
- the advisor, if any, which is a second model that the agent consults and which must form a valid pair with the new model

Then run typical tasks on both agents, such as last week's reports, and compare three things: the results, the cost and the latency. The update to the original agent comes after that comparison.